After a staging secret was promoted to live use, Lucas found that its name and tags still said otherwise. His game studio runs Claude on Google Cloud, and he wants to correct both without creating a replacement.

Update a Credential on Google Cloud (Anthropic managed) edits an existing credential in its vault. The endpoint is in beta, and this curl call changes the name and one metadata key:

```bash
curl https://claude.googleapis.com/v1/projects/$ANTHROPIC_GOOGLE_CLOUD_PROJECT/locations/global/workspaces/$ANTHROPIC_GOOGLE_CLOUD_WORKSPACE_ID/invoke/v1/vaults/$VAULT_ID/credentials/$CREDENTIAL_ID \
    -H 'Content-Type: application/json' \
    -H 'anthropic-version: 2026-10-21' \
    -H 'anthropic-beta: managed-agents-2026-04-01' \
    -H "Authorization: Bearer $(gcloud auth application-default print-access-token)" \
    -d '{"display_name": "Example credential", "metadata": {"environment": "production"}}'
```

The project and workspace ID travel in the URL, and `gcloud` supplies the access token. Lucas picks a `display_name` of 1-255 characters. Sending `environment` as a string upserts that key, and his other metadata keys remain. The optional `auth` field, which carries new authentication settings, is not needed for this change.